A head of legal planning a small team abroad hopes for a quick lookup chart of notice periods and mandatory leave for the country, so that he can skip a call with a local firm.

The international-expansion skill in Anthropic's employment-legal plugin deliberately keeps no such chart. In Step 4 it produces a structured outside-counsel briefing request instead of using a stored country reference table. Its reasoning is that substantive local law varies by country, by role and headcount, and by industry, and that it changes frequently. That covers matters such as entity requirements, termination protections, notice periods, mandatory leave, restrictive covenants and work authorization.

Claude's instruction is to "Treat every country as a country that requires verification — do not rely on the skill's own knowledge." He receives a drafted request to send to local counsel, who supply the substantive answers.